An engineer at a freight-tracking company defines the team's Claude agents in Terraform and worries that a fresh checkout might pull a newer plugin release that no longer accepts the configuration.

The worry is justified: the Anthropic Terraform provider, `anthropics/anthropic`, is in beta, and breaking changes are expected. The answer is to pin it to one minor version in the root module, the top-level configuration where Terraform runs:

```hcl
terraform {
  required_providers {
    anthropic = {
      source  = "anthropics/anthropic"
      version = "~> 0.3.0"
    }
  }
}
```

The value `~> 0.3.0` is an example. When writing the block, the engineer checks the Terraform Registry and substitutes the newest minor version listed there. Moving to another minor version then takes a deliberate edit of that line.